**We already keep conventions in CLAUDE.md and AGENTS.md. I assumed PR Steward ignores those and only looks at its own skill file, so do I need to copy everything over?**

PR Steward doesn't ignore them. The agent, which works on GitHub pull requests by pushing fixes, reads `.claude/skills/steward/SKILL.md` for repository-wide rules, and it also reads instructions from files such as these at the repository's root:

* `CLAUDE.md`
* `.claude/CLAUDE.md`
* `.claude/rules/`
* `AGENTS.md`

Pay attention to the branch. PR Steward reads these files from the default branch, so the version that counts is the one merged there. If you edit `CLAUDE.md` on a feature branch, merge the edit to the default branch for PR Steward to read it.